**Plugging a browser driver into an existing message loop**

*Our service already has its own loop around the Messages API, and rewriting it around the SDK's tool runner isn't appealing. Can we still give Claude a browser through the SDK class?*

Yes. The browser toolset, in beta in Anthropic's Python and TypeScript SDKs, works with a loop you write yourself. Your driver is a subclass of `BetaAbstractBrowserToolset20260801`, and its members are browser actions such as `navigate` or `screenshot`. Put the driver in `tools` (`browser` in Python, `browser.toJSON()` in TypeScript). When Claude calls a member, answer it with the driver's `tool_result` method, spelled `toolResult` in TypeScript.

One duty moves to your code: the browser use tool requires stopping at a turn's first failed call. Your loop answers the remaining calls of that turn without running them.